**Claude Cowork gave me 14 slides, which is too long for my board slot. Start over?**

There's no need to restart. Treat the first deck as a draft that you direct with follow-up prompts. Fourteen slides is more than most board slots hold, and cutting gets easier when the data appendix that came with the deck can absorb the detail. Claude Academy's example uses this follow-up:

> Cut the deck to ten slides without losing the argument. Fold the engineering velocity detail into the appendix, merge the churn slides, and keep the revenue reconciliation slide intact. Update the speaker notes to match.

The prompt sets a slide count, says what moves or merges, protects one slide and keeps the notes in sync.